Before letting his team try a new tax lookup aid, the operations manager at a financial planning firm asks three practical questions: does it change anything, does someone have to sign up, and can planners pass its output to clients as advice? For the AdvisorWorld Reference Data plugin in the Claude marketplace, the answers are plain. All seven of its tools are read-only. None of them requires an account or an API key, so there are no credentials for him to set up. On the third question the answer is no: the plugin provides reference information on U.S. state income, estate, and inheritance tax, and its listing states that this is "not tax or legal advice."